Priya maintains a recipe publisher's photo catalog. She asked the Claude API about 40 distinct stored file IDs in one request and got 37 records back. No error appeared, so her cleanup job, which waits for an exception to mark stale entries, marked nothing.

This is how List Files (`GET /v1/files`) in the beta Files API treats the `ids[]` query parameter, which restricts results to a given list of file IDs. Any ID that does not resolve to a visible file, including a deleted file, is silently omitted instead of causing an error.

Priya should compare the IDs she sent with the `id` values in the response's `data` array; the difference is her set of unresolved IDs. The missing records aren't waiting on a later page, because an `ids[]` response is always a single page with `next_page` null.